A photographer's agent is angry about stolen images on a retailer's website and wants the letter to call the copying blatant, shameless and outrageous. The cease-desist skill in the ip-legal plugin of Anthropic's claude-for-legal repository directs Claude to draft differently. Its first drafting rule is "Specificity over adjectives."

Under that rule a cease-and-desist letter carries dates, URLs, registration numbers and samples. The skill gives its reasoning in one line: "Adjectives are a draftsperson's tell that the facts are thin." For the agent, the useful preparation is to collect the URLs of the pages showing the photographs, the dates on which they appeared, the copyright registration numbers and samples of the copied images, since those are the details the skill wants in the letter.